# How to Deploy the Claude Customer Support Agent Quickstart with AWS Amplify

These steps deploy the Claude Customer Support Agent, a quickstart in the anthropics/claude-quickstarts repository that pairs Claude with Amazon Bedrock Knowledge Bases. Its README describes the project as a prototype provided "as-is" and not intended for production use. It may contain bugs, it carries no warranties or guarantees, support may be limited or unavailable, and use is at your own risk.

**Create the app**

1. Open the AWS Console and select Amplify.
2. Click "Create new app".
3. Select GitHub, or your preferred provider, as the source, and choose the repository.
4. Edit the YAML file so that it contains the build configuration given in the project's README.
5. Either create a new service role or use an existing one.
6. Click "Advanced settings" and add these environment variables:

   ```
   ANTHROPIC_API_KEY=your_anthropic_api_key
   BAWS_ACCESS_KEY_ID=your_aws_access_key
   BAWS_SECRET_ACCESS_KEY=your_aws_secret_key
   ```

   Keep the leading "B" on the two AWS keys. According to the README, AWS doesn't allow keys in Amplify to start with "AWS".
7. Click "Save and deploy" to start the deployment.

**Grant Bedrock access if you created a new service role**

Once the application is deployed, a newly created role needs a policy attached:

1. Go to your deployments page and select the deployment you just created.
2. Click "App settings" and copy the Service role ARN.
3. Find that role in the IAM (Identity and Access Management) console.
4. Attach the "AmazonBedrockFullAccess" policy to it.

With that policy in place, the Amplify app has the permissions it needs to interact with Amazon Bedrock.